`content` on a Claude Managed Agents `system.message` event, the event that appends system-level context mid-session, accepts 1-1000 text items. Each item has `type` set to `"text"` and a `text` string. This Python event object holds a single item, the smallest allowed list:

```python
{
    "type": "system.message",
    "content": [
        {"type": "text", "text": "The user's current timezone is America/New_York."},
    ],
}
```